Picking the right identifier out of a Claude Managed Agents webhook follows a naming rule: use the field that is named for the resource. A session event supplies `data.session_id`, and a `vault_credential.refresh_failed` event supplies `data.vault_credential_id`. A session payload also shows a generic field with the same value as `session_id`, but that field, `data.id`, is deprecated and should not be relied on. An Anthropic Python SDK example, with `data` taken from `event.data` and `alert_oncall` defined by the application:

```python
if data.type == "session.status_idled":
    session = client.beta.sessions.retrieve(data.session_id)
elif data.type == "vault_credential.refresh_failed":
    alert_oncall(data.vault_credential_id)
```